A new federal or state agency that wants access submits its request at claude.com/solutions/government, which is the starting point for Claude for Government. For configuration guidance tied to FedRAMP, under which the platform's environment is authorized at the High level, the place to look is Anthropic's trust center. The document published there is the FedRAMP Secure Configuration Guide.